**Watching context and reviewing edits with sample mods**

A mobile developer, Sandeep, has two recurring annoyances in Claude Code. He loses track of his context window during long sessions, and after a large turn he opens files one by one to work out what Claude edited.

Two of Anthropic's sample mods match these problems. Mods are plugins that change how Claude Code looks and behaves.

- `token-weather` draws a forecast of the context window above the prompt.
- `replay-theater` adds a `/replay` command that steps through the file edits Claude made in the last turn.

Both are in the `claude-code/mods` directory of the `anthropics/claude-code-playground` GitHub repository. Sandeep can clone it and load a mod's directory for one session with `--plugin-dir`. The samples come as they are, without support, and they run with his permissions.